**gpg says the Claude Code key is "not certified". Did my verification fail?**

*I verified a release's `manifest.json` and got a scary WARNING. Should I throw the download away?*

The warning alone is no cause for that. With default settings, `gpg` prints `WARNING: This key is not certified with a trusted signature!` for a freshly imported key, and this is expected. The line showing that the cryptographic check passed is `Good signature from "Anthropic Claude Code Release Signing <security@anthropic.com>"`. Then confirm that Anthropic's key did the signing by comparing the `Primary key fingerprint` line at the end of the output with the published value:

```text
31DD DE24 DDFA B679 F42D  7BD2 BAA9 29FF 1A7E CACE
```

Proceed only if they match and no `BAD signature` appears. Otherwise, don't use that manifest.